**Are there any third-party benchmark numbers for Claude Opus 4.6 on SEC filings or tax?**

Anthropic cited two Vals AI benchmarks on February 5, 2026. The first is Finance Agent, an external benchmark that evaluates models on research of the SEC filings of public companies. Anthropic reported that Claude Opus 4.6 was state-of-the-art there at 60.7%, a 5.47% improvement from Claude Opus 4.5. The second is TaxEval, on which Anthropic reported Claude Opus 4.6 as state-of-the-art at 76.0%. Both results were offered as evidence for the model's financial analysis ability, and the state-of-the-art label reflects standings as of that date.